Four services at a hotel chain call `predict_queue(text)`, an older machine learning model that returns one label for each guest message. A developer swapping in Claude has started rewriting all four callers to accept a pair of values.

Anthropic's guidance for ticket routing on the Claude API points the other way. Deployment starts by defining the signature of the function that wraps the Claude call, and when a traditional ML automation already exists, the new function should follow that automation's signature. The example signature is for teams with no such automation: in Python, `classify_support_request` takes a `ticket_contents` string, calls `claude-haiku-5-5` and returns `summary, intent`, a one-sentence summary and the category label. The hotel can keep its old shape and return only the label.

```python
# No existing automation: use the example signature
summary, intent = classify_support_request(ticket_contents)

# Existing automation: keep its signature
def predict_queue(text):
    summary, intent = classify_support_request(text)
    return intent
```